Older Zoom Team Chat apps have legacy fields in Zoom Marketplace that supply a token for the legacy verification path. The Zoom plugin's Team Chat environment variable reference, in Anthropic's knowledge-work-plugins repository, stores that token under the `.env` key `ZOOM_VERIFICATION_TOKEN` and labels it "Legacy only". It advises choosing secret-token signature verification, which uses `ZOOM_SECRET_TOKEN`, in preference to this legacy token.